**Where gaps, assumptions and mismatches are reported**

Items waiting on a decision, other gaps, run assumptions and part-number normalizations are gathered in one collapsed block just above the footer of the morning-plant-pulse short Operations page. The same block holds "Mismatched records · N", limited to classes 1–5 and 8, followed by integrity flags and a last entry for what was checked with nothing wrong. The Claude for Manufacturing plugin titles this block "Data problems".